**Partner driver or your own: starting a desktop agent**

A partner's ready-made driver is the first option when you want Claude to operate a desktop with mouse, keyboard, and screenshots. If you write the driver yourself, the minimal VNC example in the claude-quickstarts repository, available in Python and TypeScript, shows the pattern, though it isn't meant for production. Each of the 17 computer use tools, `left_click` and `screenshot` among them, maps to one method, and those methods go on a subclass of the beta SDK class `BetaAbstractComputerToolset20260801`.